**Q: I can't find a slash command for feature-risk-assessment in Claude for Legal's product plugin. Did I miss it?**

You didn't miss anything. In the product-legal plugin of Anthropic's Claude for Legal repository, feature-risk-assessment is a skill with no slash command. It deep-dives the risk of a single feature when launch review flags it. The launch review itself does have a command, `/product-legal:launch-review`.

One more product-legal component is listed without a slash command: launch-watcher. That is a scheduled agent, and it monitors the launch tracker for upcoming reviews. The risk assessment, like other Claude for Legal output, is a draft that an attorney reviews and verifies.